**The switched-on tool that Claude Desktop treats as unlisted**

Ordinarily, turning a tool on in a Claude for Government connector's tool policy means Claude Desktop requires approval at every use. One kind of tool departs from this: once on, it is handled the same as a tool the administrator never listed. These are tools built for the interactive pages, called widgets, that a connector displays in Claude Desktop. An administrator can recognize them in the policy list by the **Widget tool** badge.